A team lead relies on a Claude Code plugin hook to block certain actions, such as edits his team agreed to keep out of a release branch. He asks a colleague what happens if the hook never gets to see an action, or sees it but can't return its decision.

Since Claude Code 2.1.299, the action is refused. That release changed actions a plugin hook can block so that they are refused, not let through, in two situations: when the hook cannot be handed the action, and when the hook cannot hand back its answer.

Sometimes the tool has already run, so there is nothing left to stop. In that case the tool's result is withheld. For the team lead, a breakdown in passing an action to the hook or getting its answer back ends in a refusal or a withheld result.